# Review of a migration plan for Claude Desktop (Claude for Government)

A member whose organization allows export and import between computers drafted this plan for moving Claude Desktop data with a zip file. Comments follow each step.

**Step 1: "Export from the old computer and close the dialog."**
The clicks are **Settings > Import & export**, **Export**, then **Export** again in the dialog, followed by choosing a save location. Read the last screen before closing, since it lists anything the export skipped.

**Step 2: "Leave the zip file in a shared folder."**
Change this. The file is not encrypted, so it must stay private and be copied only in a way the organization allows. Add a final step that deletes every copy when it is no longer needed.

**Step 3: "Import, then deal with my Code folders."**
Reverse the order. Copy the folders you work in to the same place on the new computer, open each in Code, and select **Trust workspace** before importing the zip file.

**Step 4: "Hand back the old computer right after exporting."**
Keep it until the move is finished. This is a copy, not a sync, and your data stays on the old computer.

**Step 5: "If I dislike the result, remove the import and everything resets."**
**Remove** and **Remove all** sit under **Import history** on the **Import & export** page, and the dialog shows how many conversations and projects it will delete. Removal cannot be undone, and it takes imported conversations you have continued, along with their new messages. It is also not a full reset. Imported project files remain until you delete them, by default in `Claude/Projects` in your home folder, and the zip import's other data, such as memory and skills, remains too.